**Blocking Claude Code releases newer than an approved version**

An organization that allows Claude Code only up to 2.1.345 can make anything newer exit as it launches. The user then sees a message directing them to install an approved version by the organization's approved method. The ceiling comes from the managed setting `requiredMaximumVersion`, available in Claude Code v2.1.163 or later, and administrators place it in `managed-settings.json`:

```json
{
  "requiredMaximumVersion": "2.1.345"
}
```